"Tell me why before you call the tool" is an instruction that goes unheeded when a Claude API request obliges Claude Opus 5 to make the call. The first thing returned is the `tool_use` block, with no explanation preceding it and no `thinking` block in the response, because the model skips thinking. According to Anthropic's testing, omitting the explanation doesn't appear to reduce performance. This is how forced tool use behaves, whenever `tool_choice` has type `any` or `tool` on a model that accepts it.